# Self-test: trimming tokens without losing the prompt cache on the Claude API

Prompt caching lets repeated requests read an unchanged prefix cheaply instead of writing it again. Answer each question before reading the solution.

**1. A change removes input tokens from each request. Is that enough to ship it?**
No. Trimming levers interact with the cache and with each other, so the measure is the net effect on cost. After each change, cache diagnostics should confirm that the cached prefix has survived.

**2. Caching is already on. Can input trimming still save anything?**
It did in Anthropic's test on an earlier model. An issue-triage agent handled 20 real bug reports with screenshots, and a longer variant of the job consumed 2.6 times the tokens. Image resizing and tool search cut the cost of both runs beyond what caching had achieved.

**3. An agent uses context editing, which clears stale tool results. Should it clear often in small amounts or seldom in large ones?**
It should clear in a few large batches, since each clear costs a cache write.

**4. An agent on Claude Sonnet 5.5 has a history that keeps growing. Should application code rewrite old tool results?**
No. Claude Sonnet 5.5 has preserved thinking, which means that editing an earlier turn invalidates the thinking blocks after it. Use server-side compaction, which replaces history with a summary and doesn't count as rewriting a tool result. Server-side context editing is exempt in the same way.

**5. Does server-side compaction rule out failed requests on models with preserved thinking?**
Not entirely. Any turns retained after the compaction's summary are subject to their own rules on whether to send their thinking back or remove it, and a request can still fail.